**Q: With `enforceConsoleSignInOrgList` on in Claude Desktop, is an empty `forceLoginOrgUUID` the same as leaving it out?**

The two cases have opposite results. In Claude Desktop 5.11492.0 or later, `enforceConsoleSignInOrgList` makes the app refuse Claude Console sign-ins to organizations that `forceLoginOrgUUID` doesn't list. If `forceLoginOrgUUID` is unset or blank, the enforcement key limits nothing. If it is an empty array (`[]`) or unreadable while enforcement is on, the app allows no Claude Console organization at all.

An unreadable `enforceConsoleSignInOrgList` value counts as `true`. Windows has a separate case: a key with a registry value type that the app skips counts as unset, so the list isn't enforced.